**Q: Our team figures an automated scan finds most accessibility bugs, so the rest of the accessibility-review skill's testing steps are optional polish. Fair?**

Not according to the skill. The accessibility-review skill in Anthropic's Design plugin says an automated scan catches only about 30% of issues. The scan is the first of five steps in its testing approach for a WCAG 2.1 AA audit. The second is navigating with the keyboard only. The third is screen reader testing, for which it names VoiceOver and NVDA. The fourth is verifying color contrast, and the fifth is zooming to 200% to see whether the layout breaks. By the skill's own estimate, stopping after the scan would leave most issues undetected.